**Q: What does the root path of the Claude Tag gateway sample return?**

In anthropics/claude-tag-wif-gateway-sample, `GET /` and `POST /` are the readiness routes. They run the same token validation and principal mapping as every other route, and the response depends on how far the caller's Claude Tag identity token gets:

- `{"ok": true}` goes to an agent whose token is valid and maps to a principal.
- 403 is returned for a valid token with no mapping.
- 401 is returned for any other token failure.
- 503 is returned if the issuer's key set cannot be fetched.

This route is also what answers the Claude Tag console's connection check.